If you set a model, effort level, or fast mode for new background sessions in Claude Code's agent view and want to take it back, enter the same command in the dispatch input with `default` as its value, as in `/effort default`. Making a choice works in two ways: write the value after the command, like `/model opus`, or type `/model`, `/effort`, or `/fast` by itself and select from a list. Agent view is a research preview opened with `claude agents`; `/effort`, `/fast`, and `/model` with no value need v2.1.299 or later.